**Turning a tool's return value into text for the Claude API**

Local Python tools can return lists, dicts or other values, and the November 24, 2025 Claude Cookbook agent loop converts each one to a string before sending it back. That loop demonstrates programmatic tool calling (PTC), the beta (`advanced-tool-use-2025-11-20`) in which Claude calls tools from code in the code execution environment. The conversion depends on the value:

- A list that has items and starts with a string uses `"\n".join(result)`.
- A dict, or any other list (an empty one included), uses `json.dumps(result)`.
- Any remaining type uses `str(result)`.

The string that results fills the `content` field of the `tool_result` block.

```python
{"type": "tool_result", "tool_use_id": tool_use_id, "content": content}
```